Can a Claude Enterprise MCP tunnel carry a third certificate authority (CA) when a third cluster joins? It can't. One tunnel may run on several clusters or hosts, each with a separate install of the tunnel stack, but adding installs doesn't raise the number of CAs that the tunnel accepts. That ceiling is the two-CA limit. It matters for planning because installs with a setup token each contribute a CA, and a CA replacement also needs room on the tunnel.